The Claude Security plugin for Claude Code accepts two kinds of scan target. One is a whole repository. The other is only a set of changes, which can be a branch's diff, a pull request's diff, or a single commit. Once the scan has produced findings, you choose which ones to address and the plugin turns those into patches. Reviewing and applying the patches is left to you.